**Q: Can the Zoom plugin's scribe skill setup get notified about batch jobs? What address do I give it?**

The variable for that is `WEBHOOK_URL`. According to the scribe skill's environment-variable reference, in the partner-built Zoom plugin in Anthropic's knowledge-work-plugins repository, it holds a "Public HTTPS callback for batch notifications." A callback here is the URL to which those notifications are sent.

`WEBHOOK_URL` is optional. If you do set it, you supply the address yourself, and it should be a public HTTPS endpoint that you control. That description carries three conditions: the endpoint is public, it uses HTTPS, and it is under your control. A companion variable, `WEBHOOK_SECRET`, is used to verify Zoom callback signatures.